**Q: We run a lot of services, and I lose track of which version is where and how much CI we're consuming. Would connecting Claude to CircleCI help with that sort of routine housekeeping?**

Both of those chores fall under the day-to-day project management that the CircleCI MCP Server supports. Through this remote server, which CircleCI hosts, Claude can check component versions across your fleet. It can also pull usage data for cost and consumption analysis. The connector's tool list includes `list_deploy_component_versions` and `download_usage_data`. You make these requests in natural conversation with Claude instead of digging through the CircleCI dashboard or running CLI commands.